Fetching a vault (a store of credentials for agents) with AWS credentials means signing the curl request. The signing option is `--aws-sigv4 "aws:amz:$AWS_REGION:aws-external-anthropic"`, and the keys are passed as `--user "$AWS_ACCESS_KEY_ID:$AWS_SECRET_ACCESS_KEY"`. The region appears in the hostname too, since the URL is `https://aws-external-anthropic.$AWS_REGION.api.aws/v1/vaults/$VAULT_ID`. This is how the beta Claude Managed Agents endpoint Retrieve a Vault is reached on Claude Platform on AWS.